Lonely Planet, which Anthropic called one of the world's most trusted sources of travel information, was using Claude 2 on Amazon Bedrock as of August 2023. According to Anthropic's announcement of August 23, 2023, the Lonely Planet team applied the model to unlock decades of travel content and to help customers plan memorable trips. Amazon Bedrock is a fully managed service that makes foundation models accessible via an API.